**There's a site I use daily that has no API, and it's behind a login. Can Claude Code automate it somehow?**

The Chrome integration for Claude Code handles this case. It controls your browser and automates browser tasks using your logged-in sessions, so Claude works in the sites where you're already signed in. Typical uses are testing web apps, filling forms, and automating sites that offer no API, which matches your situation. For a service that has an API but no built-in integration, MCP servers and connectors are another option, and they can link Claude Code to tools such as Linear, Notion, Google Drive, or your own internal APIs.